The README of the Common Room plugin for Claude names two origins for contact data. One is the set of tools that a workspace connects to Common Room (CRM, product, community, website), whose data Common Room processes on the company's behalf under its agreement with that company. The other is Common Room's enrichment and Prospector data. For that second category, the stated basis is Common Room's legitimate interests in providing business contact data, whether it comes from licensed vendor datasets or publicly available sources.